What should a Go program expect to log right after asking Claude to cancel a Message Batch, one of the asynchronous jobs of the Message Batches API? The word is `"canceling"`. It appears in the `ProcessingStatus` of the batch object that comes back from the request, alongside an error value that should be checked first. Both values are the result of `client.Messages.Batches.Cancel`.

```go
b, err := client.Messages.Batches.Cancel(ctx, batch.ID, anthropic.MessageBatchCancelParams{})
if err != nil {
    log.Fatal(err)
}
fmt.Println(b.ID, b.ProcessingStatus) // status prints "canceling"
```